Mei is writing an onboarding note for new analysts at a cosmetics brand. The team uses a planning plugin with Claude, and she wants a short list of its parts so that newcomers can see which one matches their question.

TrueGradient Planning Analysis, a plugin in the Claude plugin marketplace, contains five skills:

- `truegradient-forecast-accuracy` measures forecast accuracy, bias or error trend over past months.
- `truegradient-forecast-change` compares two forecast families within one experiment.
- `truegradient-forecast-lookup` looks up the final forecast, actual sales or a forecast uncertainty interval.
- `truegradient-forecast-risk` ranks where the most forecast risk lies.
- `truegradient-supply-inventory` answers supply and inventory questions.

Her note can add two conditions from the plugin's listing. The skills answer from final, approved TrueGradient data only, and the plugin requires the TrueGradient connector from Claude's connector directory.